**Examples pattern: when to use it and why**

The examples pattern applies to Agent Skills on Claude Platform whose output quality depends on seeing examples. The author writes a sample input, follows it with the output that it should produce, and repeats this for several cases, just as in regular prompting. The reason for doing so is clarity: worked pairs communicate the desired style and the right level of detail to Claude better than descriptions alone can.